**We own three email domains and were thinking of rolling out Claude Enterprise to them one at a time. Any reason not to claim them in phases?**

Timing is the reason. Domain claiming migrates personal Claude accounts on your verified domains into the Enterprise workspace, and each claim includes only the domains verified when it was initiated. If you onboard in phases, every phase needs its own claim, and each claim has to finish its 30-day window before the next can start. Three phases means three windows, one after another.

When possible, verify all of your domains before you initiate a claim. A single claim and a single deadline then cover every account across those domains.